**Instruction text compared with example text in the anthropics/healthcare protocol template**

The file FDA-Clinical-Protocol-Template.md, part of the clinical-trial-protocol skill in Anthropic's anthropics/healthcare repository, is a format for writing clinical trial protocols. It holds two types of text, which look different, do different jobs and are treated differently when the protocol is written.

**Appearance.** Instruction/explanatory text is indicated by italics. Example text is indicated in [regular font], and within it <angle brackets> mark a spot where specific information needs to be inserted.

**Purpose.** The italic text tells the writer what content should be included. It also says when a section should be left blank. Many headings, for instance, carry the instruction "No text is to be entered in this section; rather it should be included under the relevant subheadings below." Example text has another role: it is included to further aid protocol writing.

**Treatment.** Instruction/explanatory text has one outcome, which is deletion, and the footnotes to it should be deleted as well. Example text has three possible outcomes. It can be incorporated as written. It can be tailored to suit the study intervention, which means the drug, biologic or device, along with the design and conduct of the planned trial. If it is not appropriate to the protocol, it should be deleted like the italic text.

In a finished protocol, therefore, none of the instruction/explanatory text remains, while example text may survive unchanged or in modified form.